A stop button that was meant to pause only the main conversation can end up halting every subagent too. In a Claude Managed Agents (beta) multiagent session, this happens when the client names no thread: all non-archived threads get interrupted, from the primary thread to each delegated one. The cause is a `user.interrupt` event that omits the `session_thread_id` field. Sessions with dynamic workflows turned on add a qualification, since separate interrupt rules govern open workflow runs and the threads that belong to them.